**New to this: if I list hosts in `allowedEgressHosts`, does that also stop Claude's Web Fetch tool from going anywhere else?**

It doesn't. In Claude Desktop Code sessions, `allowedEgressHosts` restricts the network sandbox for shell commands to the hosts you list, provided the sandbox is running. The same key also generates `WebFetch` allow rules covering those hosts. Entries that open a host to Web Fetch alone are the exception and get no such rule from the key.

Allow rules only allow. They don't block other hosts, so you can't count on them to keep Web Fetch away from sites that are missing from your list.